**Q: The deck Claude made is fine, but it leads with the wrong idea. Start over?**

There's no need. Ask Claude for the reorder as a follow-up in the same Claude Cowork conversation, and say what should come first and how long the deck should be. With Claude Opus 5.5, the file output stays complete on the rebuild. For a 9-slide plate tectonics deck, the follow-up prompt could be:

```
Rebuild the slide deck so it opens with the surface results (mountains, trenches, earthquakes) and gets to boundary types second. Keep it to 9 slides.
```

The rebuilt deck has the new emphasis and the same slide count.